A brewery's onboarding script configures Claude in a new Slack channel and wants the final, effective configuration back in the same call. The developer added the flag that works on reads, and now the call fails.

That flag is `include_inherited`, a query parameter of the Claude Tag API (beta; Claude Enterprise organizations only). It belongs on `GET` requests. A setup or an update always answers with stored values, meaning what the channel or workspace holds itself, and sending `include_inherited` with one returns `400`. A value that isn't a boolean also returns `400`.

The script needs two steps: make the change without the parameter, then read the channel with `include_inherited=true`. That second request can return `503`, which means the API couldn't read one of the levels that settings are inherited from. The right reaction to that `503` is to send the request again.